# Pairing session: an engineer's first release job for the Plugins API

*A new engineer and a mentor at a Claude Enterprise organization discuss automating uploads with the Plugins API, which is available to Claude Enterprise organizations only.*

**New engineer:** I want one job that pushes builds to every plugin in our inventory.

**Mentor:** It can't cover all of them. `POST /v1/organizations/plugins/{plugin_id}/versions` works for plugins that the organization owns and that sit in a `manual` marketplace. It needs an Enterprise Admin API key with `write:plugins`, and it gives you back the version it created.

**New engineer:** What happens with the rest?

**Mentor:** A plugin that belongs to a member returns `403`. A plugin from a Git-synchronized marketplace returns `400`, so you edit its repository.

**New engineer:** Is the request body different from creating a plugin?

**Mentor:** It has the same `files[]` and `release_notes` fields and the same upload requirements, plus one rule: the manifest's `name` has to equal the plugin's `name`. Break that rule or the requirements and you get `400`. Send more than 200 MB and you get `413`.

**New engineer:** Two of our builds sometimes finish together.

**Mentor:** Then one may see `409` without an `error_code`. It means another upload to that plugin is still running, or someone's served-version change is. Wait briefly and retry.

**New engineer:** And a `503` means I lost the upload?

**Mentor:** Look at the code first. `503 registration_pending` tells you the version was stored and only its registration failed to complete, so don't log it as "nothing happened."